**Can I call our MCP tunnel "test" for now and rename it once it goes live?**

Pick the real name up front, because a Claude Enterprise MCP tunnel's name can't be changed after creation. An Owner enters it in claude.ai after opening **Organization settings > Tunnels** (`https://claude.ai/admin-settings/tunnels`) and clicking **Create tunnel**. The organization must already have access to MCP tunnels.

The new tunnel has two identifiers that the deploying engineer needs. The **Tunnel ID** begins with `tnl_`, and the **Domain** looks like `abc123.tunnel.anthropic.com`. Both go into the Helm chart's `values.yaml`:

```yaml
tunnel:
  id: tnl_01...
  domain: abc123.tunnel.anthropic.com
```